Cutting cost without giving up the 1M context window and 128K max output of Claude Opus 4.7 points to the two cheapest current Claude models, each with `medium` as its default effort on the Claude API. For $2 / $10 per million input / output tokens, always-on adaptive thinking, and an October 2026 knowledge cutoff, the model is Claude Sonnet 5.6. For prices starting from $0.10 / $0.50, adaptive thinking, and a June 2026 cutoff, it is Claude Haiku 5.5.